**Tool search fields and LLM gateways**

Tool search in Claude Code adds `defer_loading` tool fields and `tool_reference` blocks to requests by default, along with the `anthropic-beta` header that enables them. If `ANTHROPIC_BASE_URL` points at an LLM gateway and every request fails with a 500-type server error, confirm that both the gateway and its upstream accept these fields. Before v2.1.304, tool search was off behind a gateway unless you turned it on with the `ENABLE_TOOL_SEARCH` environment variable.